**How to spell a key for a Claude API computer keypress**

Capitalization does not matter when naming a key in the Claude API's beta computer toolset, so "Return" and "return" refer to the same key. Supported common names include the directions "Up", "Down", "Left" and "Right", the navigation keys "Home", "End", "Page_Up" and "Page_Down", the deletion keys "Delete" and "BackSpace", and also "Return", "Tab" and "Escape". These naming rules are defined for the action called `key`, whose input might be:

```json
{ "text": "backspace" }
```